**`version` in `plugin.json`**

The `version` value in a plugin's `plugin.json` file is what installed copies of the plugin use to tell that an update exists. For a plugin listed in the Claude directory, a developer who sets `version` should raise it with every release. The advice is conditional: it applies when the field is set. A release itself is made by pushing to the branch or tag that the directory tracks for the plugin.